**"Accounted for": judging entries under Certificates**

"Accounted for" is the test applied to each certificate authority (CA) under **Certificates** on a Claude Enterprise MCP tunnel. A CA that nobody can account for means also responding to the tunnel as compromised, and that holds even if an Owner (Owner or Primary Owner) has revoked it. One entry for a CA that an install lost passes the test, except when its key could be exposed. Research preview tunnels come under this rule on release 3.0.0 or later.